**Questions and answers: skill activity fields in the Claude Compliance API**

These answers concern skill activities returned by GET `/v1/compliance/activities`.

*Can I tell whether a skill reached a member personally or through a group?*
On `claude_skill_auto_enabled`, the activity for a skill turned on automatically, the optional `shared_via` is "direct" for a share with the member, "group" for a share with a group they belong to, or "unspecified". The sharer can appear in `shared_by_user_id` and the time of sharing in `shared_at`, a date-time. `skill_id`, `skill_name` and `skill_version` are optional descriptors of the skill.

*Does an automatic shutoff always mean someone edited the skill?*
No. On `claude_skill_auto_disabled`, the `reason` "auto_enable_reverted" means Anthropic turned off automatically enabled skills, independent of any change to that skill. The reason "content_changed" follows a saved or attempted change or a repeat scan, after which the skill could not be confirmed as still eligible to be on automatically. The value can also be "unspecified".

*How do I see whether a member downloaded everything or only part of a skill?*
Read `download_kind` on `claude_skill_downloaded`. It is required, as is `skill_id`, and its values are "bundle", "file", "instructions" and "unspecified". They distinguish the whole bundle, a single file and the instructions alone.

*Why is `owner_user_id` missing on a download?*
It is optional, and it is unset when the organization owns the skill. The optional `scope` field reports "organization", "personal" or "unspecified".

*Can a download be traced to a plugin?*
If a plugin carries the skill, `plugin_id` identifies it, and `marketplace_id` identifies the plugin's marketplace when there is one. `skill_name` and `skill_version` are optional on downloads too.